`/queue` is a command included in the JuzPost - Social Media Scheduler plugin for Claude. It shows the JuzPost queue, which covers three kinds of social media posts: scheduled, failed and draft. Where there is a failure, `/queue` gives the reason for it. The plugin's other command, `/post`, drafts and schedules one post from a short brief.